A Claude Code user can't reach an excluded model by pointing a permitted alias at it with `ANTHROPIC_DEFAULT_SONNET_MODEL`, `ANTHROPIC_DEFAULT_OPUS_MODEL`, `ANTHROPIC_DEFAULT_HAIKU_MODEL`, or `ANTHROPIC_DEFAULT_FABLE_MODEL`. The same restriction is checked when the user resumes an earlier session, sets `ANTHROPIC_MODEL` or `ANTHROPIC_DEFAULT_MODEL`, edits the `model` setting, launches with `--model`, or types `/model`. All of these selections are subject to the allowlist that an administrator defines with `availableModels` in managed or policy settings.